**Worked Example: Prompting Data Agent Kit Starter Pack for a Multi-Service Workflow**

Consider a database practitioner on Google Cloud whose workflow has to run across more than one service. She belongs to one of the two groups that the Data Agent Kit Starter Pack plugin is built for; data engineers are the other. The plugin is listed in the Claude marketplace on claude.com and offers these users a specialized suite of skills.

**Step 1: Work in the preferred coding agent.** The plugin's listing says it is used from the coding agent the user prefers, so she works in the one she favors.

**Step 2: Check the services.** Her workflow involves Spanner and BigQuery. Both are among the four Google Cloud services across which the plugin orchestrates end-to-end workflows. The other two are BigLake and Dataproc.

**Step 3: Ask in ordinary language.** By the listing's account, the plugin serves as an expert assistant directed through natural language prompts. An illustrative request would be:

> Help me orchestrate an end-to-end workflow across Spanner and BigQuery.

**Step 4: Adjust the prompt for other services.** A colleague whose workflow spans BigLake and Dataproc would write a similar sentence naming those two. His request also stays within the four services the Data Agent Kit Starter Pack listing gives for orchestration, and he would make it from his own preferred coding agent.